`ant beta:worker` is not supported on Claude Models on Google Cloud (Anthropic managed), and neither are the SDK worker helpers. Self-hosted sandboxes still work there, in beta, through a worker that the developer writes against the Environments Work endpoints. Two more differences apply on this platform. The worker signs in with Google Cloud credentials instead of an environment key, and the sessions it serves have no access to memory stores.